A team lead at an online retailer wants to know how thorough the automated reviews on a new repository will be. Nobody has picked a depth for that repository, and the record he pulled has no value for it either.

Claude Code Review has an organization review level, which the Claude Compliance API reports as `review_level` in the `claude_code_review_config_updated` activity from `GET /v1/compliance/activities`. The values are "low" (Quick), "medium" (Standard) and "high" (Deep). A repository without its own level uses the organization's level, so the new repository inherits it. When the organization has set no level, `review_level` is absent and the default level, Standard, applies. The missing field in his record therefore means the new repository gets Standard reviews.